**Beginner here. Claude sent my browser handler this input for a click. Can I pass it straight to my automation library?**

```json
{ "target": { "type": "coordinate", "x": 1900, "y": 40 } }
```

Validate it first. In Claude's browser use tool (`browser_toolset_20260801`), a call's `input` consists of exactly the parameters defined for that member tool, here `left_click`. The input bounds and output conventions are described to Claude, but the Claude API doesn't enforce them. Your executor, the code that runs the call, has to check the values and apply the conventions. For this input, confirm that `x` and `y` fall inside your viewport before clicking.

The absent `tab_id` is fine. Wherever that parameter is optional, leaving it out means the call applies to the active tab.